**Budgeting engineering time for an agent on Claude's Messages API. What will my team have to build?**

*Engineering manager. I want no surprises in the estimate.*

Plan for three jobs. Your team writes the agent loop (the cycle that keeps the agent working through a task), runs its own tools, and runs its own infrastructure. The Messages API path leaves all of that with the developer.

The return on that work is control. Anthropic offers three paths for building with Claude, and the Messages API gives you more control than either the Claude Agent SDK or Claude Managed Agents. If the estimate looks too large, the Agent SDK provides the loop and tool execution in a process you operate, and Managed Agents has Anthropic host the loop, tool execution and runtime.